**Q: Does the meeting extractor in the Claude Agent SDK email agent demo send every single incoming email to Claude? I assumed it had to, since the model decides what counts as a meeting.**

No. The Meeting Request Extractor listener (a TypeScript script triggered by the `email_received` event) applies a keyword filter first. It lowercases the subject and returns early unless one of four strings appears:

```typescript
const subject = email.subject.toLowerCase();
const hasMeetingKeywords =
  subject.includes("meeting") ||
  subject.includes("schedule") ||
  subject.includes("call") ||
  subject.includes("sync");

if (!hasMeetingKeywords) return;
```

Only emails that pass this check reach `context.callAgent`, the method that sends a prompt to Claude. The filter reads the subject alone, so an invitation titled "Lunch Thursday?" is skipped even when its body proposes a meeting.